Publishing is the Claude Enterprise setting that controls whether members can submit a skill or plugin to the organization library, from which it can reach the whole organization. It takes one of three values: "Off", "Requires review", or "Open". If nobody in the organization has chosen a value, a default applies. That default isn't the same for every organization, so admins should check which one is in effect for theirs.